Kenji is designing a database table to record each invitation his onboarding service sends to join the company's Anthropic organization, and he needs the column list before writing the migration.

A successful call to the Claude API's beta Create Invite endpoint, `POST /v1/organizations/invites`, returns a `BetaOrganizationInvite` object with ten fields. `type` is always `"invite"`, and `id` identifies the invite, with values like `invite_015gWxCN9Hfg2QhZwTK7Mdeu`. `email` and `role` describe the person and their organization role, while `status` gives the invite's state. Three timestamps follow: `invited_at`, `expires_at` and `accepted_at`. Finally, `created_by` records who sent it, and `rbac_group_ids` lists role-based access control groups to assign on acceptance. Kenji can use `id` as his key, and he should allow nulls in the `accepted_at` and `created_by` columns.